# When a keyboard shortcut fails in the Claude Code VS Code extension

A shortcut in the Claude Code extension for VS Code can fail because something else already uses its keys. That other user is either the operating system or Claude Code itself, and each case is fixed in a different place.

**The operating system has the keys.** On macOS Tahoe and later, pressing `Cmd+Esc` does nothing in the extension. The system's Game Overlay is assigned `Cmd+Esc` by default, so the keystroke never reaches VS Code. There are two ways out. The first frees the shortcut: open **System Settings > Keyboard > Keyboard Shortcuts > Game Controllers** and uncheck **Game Overlay**. The second leaves macOS as it is and moves the extension to another key. Press `Cmd+K Cmd+S` to open VS Code's Keyboard Shortcuts editor, search for `Claude Code: Focus Input`, and assign a new binding. The search can list the command more than once, and in that case every row gets the same keybinding.

**Claude Code has the keys.** In the extension's prompt box, `Ctrl+J` adds a new line. This one is changed in Claude Code's own keybindings file, `~/.claude/keybindings.json`, by unbinding the key. People who set the `CLAUDE_CONFIG_DIR` variable find `keybindings.json` in that directory instead. After the edit, run **Developer: Reload Window** from the Command Palette, which opens with `Cmd+Shift+P` on a Mac and `Ctrl+Shift+P` on Windows and Linux. Unbinding `Ctrl+J` this way requires version 2.1.309 or later of the VS Code extension.